**A token got pasted into one of our agent's memories and the memory is still in use. Can I go straight to redact?**

Not yet. In Claude Managed Agents (memory stores are in beta), every change to a memory is saved as an immutable version, and redaction reaches historical versions only. The version holding the token is currently the head of a live memory, which makes it ineligible. Push it into history by writing clean content over it, or by deleting the memory, and then redact it. In Python, with `mem` as the memory and `store` as its memory store:

```python
client.beta.memory_stores.memories.update(
    mem.id,
    memory_store_id=store.id,
    content="Deploys run from the main branch.",
)

versions = client.beta.memory_stores.memory_versions.list(
    store.id,
    memory_id=mem.id,
)
version_id = versions.data[1].id

client.beta.memory_stores.memory_versions.redact(
    version_id,
    memory_store_id=store.id,
)
```

The list is sorted newest first, so index 1 is the version that the update just replaced.